To find out how organizations of a certain size, in a certain region or in a certain industry use Claude, a reader can narrow a list of published stories by those criteria, or by product. Those filters belong to the customer stories page that Anthropic runs at claude.com/customers. The organizations named in its story titles include Supermetrics, Miro, Cyera, Advantage Solutions, Cox Communications, HubSpot, Brainlabs and Jamf.